**There's a long `signature` string on the thinking blocks I get from Claude in PHP. Can I trim it or strip it when I store chat history and resend it?**

Leave it exactly as you received it. In the Anthropic PHP SDK, a `ThinkingBlock` (class `Anthropic\Messages\ThinkingBlock`) holds the model's reasoning from extended thinking, and its `$block->signature` property is an opaque string, meaning it isn't something for your code to interpret. When you pass thinking blocks back to the Claude API in a multi-turn conversation, the signature must be preserved verbatim. If you save history between turns, check that your storage returns the same string it was given, with no truncation or rewriting.